**Running each invocation that Claude bundles together**

Claude's use of a batch tool, meaning one tool call that lists several other tool calls, leaves the execution to the developer's own code. Every entry has to be run, and each result labeled so Claude receives them together, with `tool_name` recording which tool ran and `output` holding what it produced. In the Claude Academy course "Claude with Google Cloud's Vertex AI", a Python function named `run_batch` does this by handing each entry to the routing function `run_tool`.

```python
def run_batch(invocations=[]):
    batch_output = []
    for invocation in invocations:
        name = invocation["name"]
        args = invocation["arguments"]
        tool_output = run_tool(name, args)
        batch_output.append({"tool_name": name, "output": tool_output})
    return batch_output
```